**I've got some training data sitting in a Google Sheet and some on Kaggle. Can Claude's Adaption plugin pull from both, or is it Hugging Face only?**

It can pull from both. The Adaption plugin for Claude, which links Claude to your Adaption account for preparing training data and fine-tuning models, imports datasets from three places: Hugging Face, Kaggle and Google Sheets. After a dataset is imported, Claude can adapt it by running it through Adaption's processing pipeline, and you can review the quality evaluations. In your case, you would ask Claude to import the sheet and the Kaggle dataset, adapt them, and show you the evaluations.